"Blocked — safety status unknown" is a separate list in the report produced by `daily-production-report`, a skill in Anthropic's Claude for Manufacturing plugin. It is the only place where a breakdown diagnosis record with no `safety_flagged` value appears. The list is placed first, above both downtime rankings, and gives the asset, the start time and the reason: "safety status missing on a diagnosis record — not ranked until confirmed." Until the flag is known, the record stays out of the minutes ranking, the frequency ranking, every total and pricing. Labelling it "unknown" and ranking it anyway is not blocking it.